**Quick check before upgrading from Claude Fable 5.1: did anyone compare the writing quality of Claude Fable 5.2?**

Early testers did. They rated Claude Fable 5.2's writing above Claude Fable 5.1's, and they found it similar in clarity to Claude Opus 5.5's.

One situation still needs attention. After long agentic work, the people who read Claude Fable 5.2's final report usually haven't seen the tool calls or files behind it, so the report has to make sense on its own. If your agent writes final reports or handoffs, add system prompt text telling it to write self-contained messages for an intelligent but low-context reader, such as Anthropic's "Communicating clearly" text.